Before assembling a course pack, an online learning platform needs to look up 40 readings whose file IDs it already stores. The developer's workaround pages through every stored file and filters the results. The Claude Files API list endpoint can check a known set in one request: he passes the file IDs as `ids[]` query parameters, up to 100 of them. All 40 readings fit in a single call.

Such a request follows different rules from a paged list. The `ids[]` parameter can't be combined with `page`, which carries a pagination cursor, or with `limit`, which sets the page size, so he removes both. The response is always a single page, and its `next_page` cursor is `null`, so his paging loop can go too. A course with more than 100 readings needs its IDs split across several requests.